The `matter-briefing` template in the litigation-legal plugin of Anthropic's claude-for-legal repository organizes its body under eight headings:

```markdown
## One-paragraph summary
## What's changed recently
## What's next
## Exposure
## Internal owners
## Risk re-assessment check
## Open questions
## For the conversation
```

The summary names the pivot fact if one has been captured. "What's next" is divided into the immediate deadline, upcoming milestones and decisions pending.